When someone says "production is down" or "we have an incident", has an alert whose severity must be assessed, needs to post an update while an incident is under way, or sits down after resolution to write a blameless postmortem, the matching skill in Anthropic's Engineering plugin (repository anthropics/knowledge-work-plugins) is incident-response. The user passes it either a description of the incident or the alert itself as the argument.